**Why not simplify the MCP tunnel's `mcp-proxy` service and mount all of `./data` into it?**

That directory can hold secrets that the proxy must not read: the certificate authority (CA) key and the connect token. The Claude Enterprise reference Compose file therefore gives `mcp-proxy` exactly three files, each as a read-only bind mount with `create_host_path: false`:

```yaml
    command: ["-config=/etc/mcp-gateway/config.yaml", "-tunnel-domain=${TUNNEL_DOMAIN:?}"]
    volumes:
      - {type: bind, source: ./config/mcp-proxy.yaml, target: /etc/mcp-gateway/config.yaml, read_only: true, bind: {create_host_path: false}}
      - {type: bind, source: ./data/tls.crt, target: /data/tls.crt, read_only: true, bind: {create_host_path: false}}
      - {type: bind, source: ./data/tls.key, target: /data/tls.key, read_only: true, bind: {create_host_path: false}}
```

The three files are the proxy's config, its server certificate and that certificate's key. The command points the proxy to the mounted config and passes the tunnel domain from `.env`.